**Are there any standard shapes for how a Claude Code plugin should call MCP tools, or does everyone improvise?**

The plugin-dev toolkit in anthropics/claude-plugins-official offers four patterns in its mcp-integration tool-usage reference, for commands and agents that call MCP (Model Context Protocol) tools. The first, the simple tool call, is one call with validation. Sequential tools, the second, chains several tool calls together. The third is batch operations, which calls the same tool multiple times. Error handling comes fourth and covers dealing gracefully with a failed call. Each pattern is presented as a short numbered list of steps in Markdown, using example names such as `mcp__plugin_api_server__search`.